**Three kinds of repeated content in a Claude prompt**

Requests to the Claude Messages API often resend the same material. Prompt caching lets the API resume from a stored prefix, and an explicit breakpoint, written `"cache_control": {"type": "ephemeral"}`, marks the block where that prefix ends. The right block depends on what repeats.

*Tool definitions.* An application that sends `get_weather` followed by `get_time` marks only `get_time`, the last tool in the `tools` array. All tools up to and including the marked one are cached as one prefix, so `get_weather` needs no marker of its own.

```json
{
  "name": "get_time",
  "description": "Get the current time in a given time zone",
  "input_schema": {
    "type": "object",
    "properties": { "timezone": { "type": "string" } },
    "required": ["timezone"]
  },
  "cache_control": { "type": "ephemeral" }
}
```

*A long document.* When users question a text such as a 50-page legal agreement, `system` holds two text blocks. The first is a brief instruction. The second carries the full text and the breakpoint. Questions go in `messages` and remain uncached, while the document becomes part of the cached prefix.

*A growing conversation.* A multi-turn chat uses two breakpoints. One sits on the text block of the long system prompt. The other sits on the last text block of the latest user message, for instance `{"type": "text", "text": "Tell me more about Mars.", "cache_control": {"type": "ephemeral"}}`. The user and assistant turns that come earlier in `messages` are sent without any marker.